**Q: My handler for Read results works on source files but breaks when Claude opens a screenshot or a PDF. How am I supposed to know what I'm getting?**

Branch on the top-level `type` key. The `Read` tool in the Python Claude Agent SDK returns a different shape depending on what Claude read, and `type` identifies which one: `"text"`, `"image"`, `"notebook"`, `"pdf"` or `"parts"`. Claude Code versions before v2.1.317 can also return `"file_unchanged"`. Only the text shape has `content`, so code that assumes it fails on the others.

```python
def handle_read(output: dict) -> None:
    kind = output["type"]
    if kind == "text":
        print(output["file"]["content"])
    elif kind in ("image", "pdf"):
        print(output["file"]["originalSize"])
    elif kind == "notebook":
        print(len(output["file"]["cells"]))
    elif kind == "parts":
        print(output["file"]["count"])
```